Telemetry and data can leave the Claude Cowork virtual machine on a user's computer outside the Cowork network allowlist when an endpoint detection and response (EDR) sensor is the one sending them. The sensor reaches its vendor's cloud and reports what happens in the virtual machine in the same manner as it reports from the rest of the machine. This is the behavior of the EDR sensor integration for Cowork on Claude Desktop, a beta for Team and Enterprise plans.